The second argument of `stream.startShareScreen` in the Zoom Video SDK for Web is an options object, passed after the preview element. `displaySurface` takes one of `'monitor'`, `'window'` or `'browser'`. Setting `audio: true` shares system or tab audio along with the screen. Setting `optimizedForSharedVideo: true` optimizes the share for video content.

```javascript
await stream.startShareScreen(shareCanvas, {
  displaySurface: 'monitor',  // 'monitor' | 'window' | 'browser'
  audio: true,
  optimizedForSharedVideo: true,
});
```